**What exactly is Doppel, and who uses it?**

Doppel is a unified security platform that stops phishing and other social engineering attacks. Its targets of protection are people and, increasingly, the AI agents that act on their behalf. Anthropic's customer case study on Doppel puts its customer base at more than 300, a group that includes dozens of the Fortune 500. Those customers are enterprise security teams led by CISOs, working in financial services, healthcare, defense, tech, retail and other sectors. They rely on Doppel to catch things like fake login pages, cloned executive voices and convincing emails that claim to come from "IT," across every channel an attacker might use.